SEP-1024 "MCP Client Security Requirements for Local Server Installation" is a Specification Enhancement Proposal (SEP) for the Model Context Protocol (MCP), created 2025-07-22. SEP-1730 "SDKs Tiering System" is another, created 2025-10-29. The two share a type and a status: both are Standards Track proposals and both are Final, which in MCP means finalized with the reference implementation complete.